**Q: Which Claude Cowork skill writes marketing copy, and what formats does it cover?**

That's `/draft-content`, one of the skills in the Marketing plugin for Claude Cowork. It drafts six kinds of content:

- blog posts
- social media
- email newsletters
- landing pages
- press releases
- case studies

The drafts come with channel-specific formatting and SEO recommendations. The Marketing plugin is a bundle of skills for content and campaign work, and the relevant skill runs when you describe your task. If an admin manages plugins for your organization, the plugin may not be available to you yet.